Screenshots from a customer show an odd exchange in a pest-control company's support chat. One message was declined, the app carried on, and Claude Opus 5.6 then told the customer that the earlier refusal seemed to be a mistake.

The app's own handling sets this up. When a safety classifier declines a request, the response has `stop_reason: "refusal"`. The developer's code reacts by adding a home-written line to the conversation that tells the model the last request was blocked, and then it continues. When an application tells Claude Opus 5.6 about a refusal and goes on, the model might say that the refusal looks mistaken.

Anthropic's documentation gives suggested wording for describing a refusal to the model. Replacing the home-written line with that wording reduces such remarks. It is described as reducing them, so the developer should allow for an occasional one.